**Deleting the root, home, a top-level folder or the working folder**

Four targets get extra caution when Claude Code is about to delete files: the root, home, a top-level folder and the working folder. A command that falls under this check waits for approval, and in a setting where nobody can answer, it is refused. Version 2.1.330 of Claude Code extended the check to cover more `rm` commands aimed at those locations.